**Q: Just starting with the TypeScript Agent SDK. Where do I pick which Claude model runs, and where do I plug in my MCP servers? Are both required?**

Both live in the `Options` object passed to `query()`, and neither is required.

`model` is a string that accepts either a Claude model alias or a full model name. Leave it out and the SDK uses the default from the Claude Code CLI.

`mcpServers` holds your MCP (Model Context Protocol) server configurations. Its type is `Record<string, McpServerConfig>`: each key is a name and each value is an `McpServerConfig` object. The default is `{}`, meaning this option contributes no servers until you add some.

If you also want a backup for when the primary model fails, the separate `fallbackModel` option accepts a comma-separated list.